**Empty or confusing subagent results in older Claude Code versions**

An empty or puzzling answer from a subagent had one known cause in Claude Code versions before v2.1.208: none of the entries in its `tools` list matched a usable tool, yet the subagent was started anyway with nothing to work with. From v2.1.208 on, Claude Code declines that launch and shows the error "Agent would be spawned with zero tools", naming the entries that failed.